A game studio keeps a wiki page of server addresses, and each programmer copies them into Claude Desktop by hand. Typos are common, and Deshawn, the studio's systems administrator, would rather have the servers already listed by name when people open the app.

Claude Desktop supports this with the `sshConfigs` key, which places named SSH connections in each user's environment picker. Where Deshawn puts the key depends on how the configuration reached the device. If he delivers the Claude Desktop configuration to devices, he adds `sshConfigs` to that configuration. If users applied the configuration locally, he adds `sshConfigs` to Claude Code's managed settings instead, because putting it in Claude Desktop's own profile, registry policy, or Linux file makes the app stop reading what users applied. In either case, `sshConfigs` doesn't turn SSH remote sessions on, and each host must match an `sshHostAllowlist` entry.